**Is there a way to make Claude call `wait` on a given turn?**

There is, if your setup permits forced tool use. With async tools on the Claude Messages API, you declare a wait tool that Claude calls when it has nothing to do or say until a slow result arrives. It counts as one of the request's tools, so a `tool_choice` of `tool` can name it.

This also affects `any`. That setting can pick the wait tool, so an application that uses `any` to get one of its own tools called has to handle a wait call as a possible outcome. Both cases apply only where the model and the thinking setting allow forced tool use.